Grace is a data analyst at a museum who helps catalogue digitized collections. She uses Claude Code a few times a month and never remembers command names, so she would prefer to say what she wants in ordinary words.

With the Pinecone plugin for Claude Code, she can. Besides slash commands such as /pinecone:query, the plugin lets users ask Claude directly in natural language. Its listing gives two example requests: "list my Pinecone indexes" and "create a new index for my embeddings model." An index is where Pinecone keeps vector data. Claude can act on such requests because the plugin connects it to the Pinecone MCP server, whose tools include list-indexes and create-index-for-model. Grace types "list my Pinecone indexes" into Claude Code and skips the step of looking up a command.